`put-account-data-retention --mode none`, an AWS CLI command under `aws bedrock`, sets the `bedrock-runtime` retention mode to `none`, so Amazon Bedrock blocks any model that would store requests or responses:

```bash
aws bedrock put-account-data-retention --mode none --region us-east-1
```

Run it in every AWS region you use, and only in accounts that have zero data retention (ZDR). Skip it and contact your Anthropic account team if a checked model's `allowed_modes` lacks `none`, or if the account or project serves Claude Fable, which `none` can block. Where the account or a project is set up for Enterprise Frontier Safeguards, ask the account team first.